Claude Opus 4.6 can take `speed: "fast"`, the setting that requests fast mode, and still run at standard speed. Code written for it may therefore contain the setting unnoticed. Claude Opus 5.6 handles the same request in one of two ways: it is billed at premium prices where that model has fast mode, and it fails with an error where fast mode isn't available. Remove `speed` before migrating if standard speed is what you want.